When an MCP client identifies itself to an authorization server with an HTTPS URL, and that URL serves a JSON description of the client, the mechanism at work is an OAuth Client ID Metadata Document. The Model Context Protocol (MCP) proposal SEP-991, created 2025-07-07, put it forward as one more way to register clients, in addition to the existing ones. The draft it relied on was draft-parecki-oauth-client-id-metadata-document-03.